**Five thinking blocks, and which subsets can be replayed**

Take a Claude API conversation that produced thinking blocks 1 through 5. Replaying 3, 4 and 5 keeps a contiguous window, and so does replaying 1, 2 and 3. Sending 1, 2, 4 and 5 leaves a hole, and swapping two blocks changes their order; preserved thinking's chain check catches both even when all other content matches. If a strip is forced, apply a deterministic rule and record it, so that later requests repeat it exactly. The hole is reported as kind `predecessor_missing` and the swap as `predecessor_reordered`, and the header's pattern reads `not_applicable`.